A subscriber who pays for Claude and then starts making API calls will find that the API usage is billed apart from the subscription. The reason is that two different products are involved. Chatting with Claude on the web, desktop, or mobile with enhanced features belongs to Claude paid plans, while API keys and model access for developers belong to the Claude Console. Anthropic designed them for different purposes. Subscribers on the Max, Ultra, and Team plans get monthly Claude API credits with their plan.